Mei, a research programmer, keeps her Python virtual environment inside her project's checkout and activates it before anything else each morning. When she asks Claude Code to follow up on her pull request with `/steward`, the watch (Claude's ongoing work on that pull request) never starts.

Activating that environment put a folder inside the checkout on her `PATH`, and a watch doesn't start in that state. The same thing happens, for example, when `claude` is started through `npx` or a package script.

She needs a session without that folder. In her shell she leaves the environment and starts Claude Code directly:

```
deactivate
claude
```

Someone without a virtual environment skips `deactivate`. Mei then types `/steward`, or `/ship` if Claude's message said to run `/ship` again, with any base branch she named before.